Jonas restored his main project folder from a backup under a different user account, and git now reports `dubious ownership`. Claude Code refuses his session's worktree (its separate git working directory), saying the protected checkout `has git metadata that could not be resolved`, and the message closes by advising him to recreate the worktree.

He should disregard that closing advice. For this ending, and for `the protected checkout <path> has a .git entry that could not be examined`, the fault lies in the main checkout's git metadata and not in the worktree's. Recreation does not apply to these two endings, and the worktree should not be deleted.

Jonas repairs the main checkout instead, resolving the `dubious ownership` refusal on its `.git`. A permissions problem there calls for the same approach. Then he retries.